**Domains look correct, but sessions can't reach them**

A shared Claude Code cloud environment can show **Limited** network access and a complete domain list while its sessions reach none of those domains. This happens in organizations with the unified HIPAA configuration applied when no Owner has saved the environment under that configuration. The remedy has two parts: an Owner saves the environment anyway, accepting any notice that appears, and afterward the developer opens a new session in that shared environment.